**If we score in the middle band on Anthropic's AI readiness matrix, we have to fix our foundations before running any pilots, correct?**

Not quite; the two happen together. In Anthropic's Enterprise AI Transformation Guide, the middle band of the readiness matrix's scoring guide is 16-29 points, called Moderate Readiness. An organization in that band is advised to begin with 3-5 strategic pilots while addressing foundational gaps, so the pilots don't wait for the gaps to be closed. Preparation before piloting is the advice for the lowest band, Building Readiness (8-15 points), where executive sponsorship and governance come ahead of 1-2 narrow pilots.